**Do refreshed tokens switch algorithms too?**

*My understanding: changing a Sign in with Claude app to RS256 affects new logins only, and older sessions either stay on ES256 or get killed. Correct?*

Neither happens. The switch applies to refreshes as well as sign-ins, so code that verifies ID tokens from a refresh has to handle RS256 too. Refresh tokens that you already hold are not revoked. The `sub` claim also stays the same, so anything you matched on `sub` still lines up. The change is reversible: set **ID token signing algorithm** to **ES256** in the Claude Console, which needs the Admin role in your organization. All of this describes the Sign in with Claude beta.